"they link to a file this pull request modifies, or carry more links than the review checks" is a **Claude Code Review** check run message about `REVIEW.md`, a repository's review instructions. It means Claude Code's Code Review skipped the root `REVIEW.md`, or as many subdirectory `REVIEW.md` files as the message states. Inspect the skipped file for three causes: too many links (more than 64 Markdown links), a link the review can't parse, and a link to a file or folder the pull request changes. For the root `REVIEW.md`, inspect the files it includes as well.